**Q: One person tells me to bump timeouts, another says to kill buffering. The symptom: only the long replies break on our self-hosted Claude Managed Agents server, which sits behind a model gateway. Who do I listen to?**

Either could be right, so find out first whether your replies stream. They stream unless the server uses the `gateway` provider with `inference.gateway.streaming` off, which is the default for the `bedrock-invoke` and `vertex-raw-predict` formats.

- **Replies stream:** Buffering is the thing to fix. Turn it off in the model gateway, or turn off streaming if you can't.
- **Replies don't stream:** Read timeouts are the thing to fix. Raise them on the model gateway and its proxies to match `limits.model_call_timeout`, 20 minutes by default.